In reg-gap-analysis, a skill of the privacy-legal plugin in Anthropic's claude-for-legal repository, three of the six regulation categories are described as follows. A data broker or ad-tech regime involves registration, opt-out and deletion mechanisms. A breach-notification regime can be standalone, or it can be embedded in a broader law. A cross-border transfer regime involves adequacy, mechanism and assessment requirements. The categories are rough and serve to direct research when the skill scopes a new regulation.